**Frequently asked questions: automating Workload Identity Federation on Claude Platform**

*We already have an Admin API key. Can our automation use it for Workload Identity Federation (WIF) resources?*
No. The service-account, issuer and rule endpoints under `https://api.anthropic.com/v1/organizations/` do not take Admin API keys, so `x-api-key` authentication does not work there. Send an OAuth access token that has the `org:admin` scope, together with the API version header.

*Where does the client find that token?*
The SDK and the `ant` CLI send the value of `ANTHROPIC_AUTH_TOKEN`, so in Python a plain `anthropic.Anthropic()` needs no arguments. In an automated workload configured for federation, they exchange the workload's identity token for an access token on their own. A curl workload performs the exchange itself and keeps the minted token in `ANTHROPIC_AUTH_TOKEN`.

*Half of our setup came from the Connect workload wizard in the Claude Console. Do we start over?*
Keep it. List the existing issuers, service accounts and rules through the API, then import them into your infrastructure-as-code state. Recreating them is not the recommended path.

*Can a new service account act in any workspace?*
Only in those where it is a member. A service account, the non-human identity behind a federated token, implicitly belongs to the organization's default workspace. For others, use `GET` and `POST` on `/v1/organizations/service_accounts/{service_account_id}/workspaces`, and `DELETE` on `.../workspaces/{workspace_id}`.

*Is every issuer editable with an `org:admin` token?*
Not every one. An issuer, which is a registered OIDC identity provider, is updated with `POST` on `/v1/organizations/federation_issuers/{issuer_id}` and read with `GET`. If it backs a rule whose `oauth_scope` is neither `workspace:developer` nor `workspace:inference`, an OAuth caller cannot update it.